**What is the Wealthbox connector in the Claude marketplace?**

The Wealthbox connector links Claude to Wealthbox, a CRM (customer relationship management system) built for financial advisors and wealth management firms. Its Claude marketplace listing sums up the purpose in one line: "Search, update, and manage Wealthbox data from inside Claude." The connector brings a firm's Wealthbox data directly into Claude, so an advisor can look records up, change them and keep them in order within a Claude conversation. The data it covers includes contacts, notes, opportunities, projects, tasks, and calendar events and meetings. The listing page has an "Add to Claude" button for adding it.